**Before the click or after it?**

Ask when the message showed up, because the displayed text on claude.ai's Security posture page may be worded differently or be in another language. If it was visible on the attestation and in the dialog box, with **Attest** unavailable, it is the message about a comment that couldn't be loaded. If the attestation showed nothing and the text came only once **Attest** was clicked, it is the message about a comment that the page no longer shows for the organization. Check what the text says as well, since the two look alike.